At a small architecture practice, Leila prepares client pitches in two passes. First she gets the content onto plain slides, and then, usually late on the night before the meeting, she goes back through every slide to make it look like the firm's own work. That second pass is where she runs out of time.

Claude for PowerPoint, which also goes by Claude in PowerPoint, helps keep a presentation on-brand from the start of building the deck. Leila describes what she needs while working in PowerPoint, and the slides that Claude generates match her brand guidelines. For her next pitch, she can begin by creating the deck from a prompt, so that the firm's branding is part of the work from the beginning instead of a final cleanup job.